**The `/fast` dialog title on Opus 5.5**

The `/fast` dialog in Claude Code had its title changed in version 2.1.304 for one model, Opus 5.5. The release removed the "(research preview)" label from that title. The changelog lists the item as a removal and describes only the label in the dialog title on Opus 5.5.